**Workspaces and named profiles in the `ant` CLI**

The `ant` CLI reaches the Claude API from a terminal, and `ant auth login` signs it in interactively through a browser. The resulting token is tied to one organization and to no more than one workspace. The API shows that token only the resources that belong to its workspace.

This binding explains a frequent surprise. A developer creates an agent, a session or a file, returns later, and finds it missing. Usually the current token is scoped to a workspace other than the one that created the resource. `ant auth status` reports the active workspace, which makes it the quickest check.

Because a token cannot span workspaces, anyone working in several needs a named profile for each. A profile is a stored set of configuration and tokens, and logging in under a new name creates it:

```sh
ant auth login --profile staging
ant auth login --profile prod --workspace-id wrkspc_01...
```

The first command opens an organization and workspace picker in the browser. The second supplies `--workspace-id`, which binds the profile straight to that workspace with no picker. Here `wrkspc_01...` stands for a full workspace ID, and the profile names are examples.

Two further commands manage the collection:

```sh
ant profile list
ant profile activate staging
```

`ant profile list` shows the profiles so that you can inspect them. `ant profile activate` changes which profile is the default, so that later commands with no other credential selection see the resources of the `staging` workspace.